A solo developer of a recipe app runs one Claude Sonnet 5 call on each commit to look for bugs. She wants more findings, but she has built no second pass to check them and assumes that a prompt mentioning later verification is off limits.

The coverage-focused review prompt that Anthropic recommends for Claude Sonnet 5 can be used even when no second step exists. It opens like this:

```text
Report every issue you find, including ones you are uncertain about or consider low-severity. Do not filter for importance or confidence at this stage - a separate verification step will do that.
```

The remainder of that prompt names coverage as the goal and requests a confidence level and estimated severity per finding. She can adopt it today. Building a real second stage is still worth considering, because taking confidence filtering out of the finding step often helps.